`Request`, imported from `anthropic.types.messages.batch_create_params` in the Anthropic Python SDK, represents one entry in the `requests` list of a message batch, a group of Claude API requests processed asynchronously by the Message Batches API. It has two fields. `custom_id` is a label that the caller picks, and `params` holds the Messages API parameters for that one request.

```python
from anthropic.types.message_create_params import MessageCreateParamsNonStreaming
from anthropic.types.messages.batch_create_params import Request

entry = Request(
    custom_id="request-1",
    params=MessageCreateParamsNonStreaming(
        model="claude-opus-5-6",
        max_tokens=16000,
        messages=[{"role": "user", "content": "Summarize climate change impacts"}]
    )
)
```